Teaching AI Fluency is a Claude Academy course for academic faculty and instructional designers. It equips them to teach AI fluency and to assess it in instructor-led settings. The course builds on the 4D AI Fluency Framework, the framework by Rick Dakan and Joseph Feller, and adds strategies in three areas: assessment, assignment design, and discipline-specific application.